# How to Set Up a Zoom Room on Zoom Phone Through the API

These steps use endpoints listed in the Zoom Phone reference of the Zoom plugin's rest-api skill, published in the anthropics/knowledge-work-plugins repository. Paths are relative to `https://api.zoom.us/v2`, and each operation ID (the operation's name in Zoom's OpenAPI document) appears in parentheses.

1. **See which rooms are not yet on Zoom Phone.** Call `GET /phone/rooms/unassigned` (`listUnassignedZoomRooms`), which lists Zoom Rooms that have no Zoom Phone assignment.
2. **Add the room.** Send `POST /phone/rooms` (`addZoomRoom`) to add a Zoom Room to Zoom Phone. A `GET` on the same path (`listZoomRooms`) lists the rooms under a Zoom Phone license.
3. **Give it a calling plan.** `POST /phone/rooms/{roomId}/calling_plans` (`assignCallingPlanToRoom`) assigns calling plans to the room. To take one away later, use `DELETE /phone/rooms/{roomId}/calling_plans/{type}` (`unassignCallingPlanFromRoom`).
4. **Give it phone numbers.** `POST /phone/rooms/{roomId}/phone_numbers` (`assignPhoneNumberToZoomRoom`) assigns numbers, and `DELETE /phone/rooms/{roomId}/phone_numbers/{phoneNumberId}` (`UnassignPhoneNumberFromZoomRoom`) removes one.
5. **Read, change or remove the room.** On `/phone/rooms/{roomId}`, `GET` (`getZoomRoom`) fetches a room under a Zoom Phone license, `PATCH` (`updateZoomRoom`) updates it, and `DELETE` (`RemoveZoomRoom`) removes it from the Zoom Phone account.

The setup requests in the order above:

```
GET  /phone/rooms/unassigned
POST /phone/rooms
POST /phone/rooms/{roomId}/calling_plans
POST /phone/rooms/{roomId}/phone_numbers
GET  /phone/rooms/{roomId}
```

Before implementing any call, check its Zoom API Hub operation page for the exact scopes, since scope names are set per operation and are frequently granular.